**Proofreading guide: retyped proxy and cloudflared settings for an MCP tunnel**

Anyone who retypes the local Docker Compose setup for MCP tunnels on Claude Platform (research preview) can check the result against the reference values below. The proxy and cloudflared are the two containers of the tunnel stack.

The proxy configuration, written to `config/mcp-proxy.yaml` with your domain substituted for the variable:

```yaml
listen_addr: ":8080"
tunnel_domain: ${TUNNEL_DOMAIN}
tls:
  cert_file: /data/tls.crt
  key_file: /data/tls.key
routes:
  echo: http://hello-mcp:9000
```

The two stack services in `docker-compose.yaml`:

```yaml
  mcp-proxy:
    image: us-docker.pkg.dev/anthropic-public-registry/images/mcp-proxy@sha256:d243d30642d39857a0579e465cb3b9bf3ae7c1141e83143bb6856777a31467a5
    volumes:
      - ./config/mcp-proxy.yaml:/etc/mcp-gateway/config.yaml:ro
      - ./data:/data:ro
    restart: unless-stopped

  cloudflared:
    image: cloudflare/cloudflared@sha256:0e56c13c7058fcef9c4f0e7d83372f82330548dbf8f8b366f3d8b506526d93b2
    command: tunnel --no-autoupdate run --url http://localhost:8080
    environment:
      - TUNNEL_TOKEN
    network_mode: "service:mcp-proxy"
    restart: unless-stopped
```

1. **The config path inside the container.** The file is called `mcp-proxy.yaml` on the host, yet it is mounted at `/etc/mcp-gateway/config.yaml`. The directory name says `mcp-gateway`.
2. **Read-only flags.** Each of the two proxy volumes ends in `:ro`. The `./data` folder appears as `/data`, the location that `cert_file` and `key_file` refer to.
3. **Two port numbers.** Port 8080 belongs to the proxy and shows up in both `listen_addr` and the `--url` argument of cloudflared. Port 9000 belongs to the sample server and appears in the route.
4. **Network mode.** The `cloudflared` service targets `http://localhost:8080` together with `network_mode: "service:mcp-proxy"`, so keep both lines.
5. **Token and domain.** The token goes to cloudflared as the `TUNNEL_TOKEN` environment variable. The domain goes to the proxy as `tunnel_domain`.
6. **Route key.** With `echo` mapped to the Compose service `hello-mcp`, the address Claude uses is `https://echo.<your-tunnel-domain>/mcp`.
7. **Image references.** Both images are pinned by sha256 digest, so compare those strings character by character.